**Q: I've managed support teams for years. My understanding is that the Chatway plugin for Claude goes beyond AI answers and also covers routing and passing a conversation to a person. Have I got that right?**

Yes. The Claude marketplace listing for "Omnichannel Customer Support - Chatway" describes four things you can use AI for. It can answer questions from your knowledge base, triage and assign conversations, hand off to human agents, and analyze support trends. The routing you have in mind is the triage and assignment, and passing a conversation to a person is the handoff to human agents. The listing's own wording is: "Use AI to answer questions from your knowledge base, triage and assign conversations, hand off to human agents, and analyze support trends."